**Slack handed me a refresh token, a client ID and some scopes. I figured they go right next to `access_token` when I add the credential to my Managed Agents vault. Is that it?**

They go one level deeper. A Claude Managed Agents vault stores MCP server credentials, and an `mcp_oauth` credential groups these values in the `refresh` block of its `auth` object. That block holds `token_endpoint`, `client_id`, `scope`, `refresh_token` and `token_endpoint_auth`. The last one is itself an array, with a `type` such as `client_secret_post` and the `client_secret`.

For Slack in the Anthropic PHP SDK:

```php
$refresh = [
    'token_endpoint' => 'https://slack.com/api/oauth.v2.access',
    'client_id' => '1234567890.0987654321',
    'scope' => 'channels:read chat:write',
    'refresh_token' => 'xoxe-1-...',
    'token_endpoint_auth' => [
        'type' => 'client_secret_post',
        'client_secret' => 'abc123...',
    ],
];
```

Set this array as the `refresh` key of the `auth` argument in `$client->beta->vaults->credentials->create`.